An hour ago, a developer at a ticket-resale marketplace connected a refunds agent to a new internal tool and ran several trial sessions. He would like to know before lunch whether the agent overstepped, and tomorrow is too long to wait.

His self-hosted Claude Managed Agents server has risk detection turned on, which means that Claude reviews the agents' sessions for risky behavior. Those checks run daily, but one can also be started on demand: he opens the console on his server and clicks **Run check**. A check covers new or changed sessions, though it skips very large ones. Each finding shows what the agent did, the evidence, and a recommended fix. Checks are billed to the organization, since reviews are calls to Claude Haiku 5.5 through its inference provider.